An operations engineer at a recruiting-software company is writing a shell script that prepares the company's AWS account for a release. The release gives employers a job-description writer built on a Claude Fable model through Amazon Bedrock, and most employers use the ordinary storage arrangement. She needs the exact line to run.

The company is an Enterprise Frontier Safeguards (EFS) platform, where EFS means retained prompts and responses stay in customer-controlled storage. Serving Claude Fable models or Claude Opus 5.6 to end customers without EFS requires setting the account's retention mode, and this AWS CLI command does it:

```bash
aws bedrock put-account-data-retention --mode aws_review --region us-east-1
```

The subcommand is `put-account-data-retention`, `--mode` takes `aws_review`, and `--region` names the Region being configured. The script runs it once for each Region in use. The platform prerequisites call for AWS CLI 2.42.0 or later.